**Worked example: converting a merchant agent onto the commerce-agents reference**

A team runs a merchant agent and reviews it with `/review-commerce-agent`, a command of the commerce-builder plugin for Claude Code (repository anthropics/commerce-agents). The command compares the agent with the reference row by row, and the team chooses two rows from the resulting conversion table. In one, system text is built per request and turn two reports no cache reads. In the other, a router sits in front of one agent per domain.

**Preparation.** No code row is converted until the agent's current service calls have been turned into a backend subclass. The command names two base classes, `StorefrontBackend` and `MerchantBackend`. With the subclass in place, the two rows can land separately.

**The request row.** The table orders this row early. Once it is converted, three things follow: the eval suite is run, the second turn shows cache reads (the commerce-prompt-caching skill tells where to find them), and the decision record is revised. That record lives in the project's `CLAUDE.md` under the heading `## Commerce agent decision record`.

**The loop row.** This row is the largest and comes last. The reference pattern is one model per conversation, with procedures as skills, and those skills are copied over without changes. The same three follow-ups apply again: evals, cache reads on turn two, and the record.

**A gap.** Suppose the team notices a merchant flow that its agent never had. The review command does not build it. That work goes to `/add-commerce-flow`, which reads the same decision record.